**Q: On Agent SDK 0.2.x for TypeScript, do I really have to open a V2 session just to ask Claude one question?**

No. The V2 API included `unstable_v2_prompt`, a one-shot convenience function for single-turn queries. You give it the prompt string and an options object with a `model` string (additional options are supported), and it returns a `Promise<SDKResultMessage>`, so you await one result instead of iterating a stream:

```typescript
import { unstable_v2_prompt } from "@anthropic-ai/claude-agent-sdk";

const result = await unstable_v2_prompt("What is 2 + 2?", {
  model: "claude-opus-4-7"
});
if (result.subtype === "success") {
  console.log(result.result);
}
```

The function disappears when you upgrade, because TypeScript Agent SDK 0.3.142 removes it with the rest of the unsupported V2 session API. The replacement is `query()`, where you look for a message with `msg.type === "result"`.